An HVAC service company's developer plans to drop an old installers' Slack channel and wants to know beforehand whether Claude is still active there. The Terraform block never mentions `enabled`, so reading the file settles nothing.

Claude Tag's channel data source, `anthropic_beta_claude_tag_slack_channel`, gives the answer. Adding this argument makes it return the settings that apply after inheritance instead of the stored ones:

```hcl
include_inherited = true
```

The developer then reads `settings.enabled`. Inheritance matters because a channel with no stored value inherits one, and Claude is on when no settings level sets `enabled` at all. If Claude turns out to be on, the API would refuse the removal with `slack_channel_enabled`, so `enabled = false` gets applied first. The Claude Tag API is in beta and available to Claude Enterprise organizations only.